`MMS080MI_LstMtPlByItmWhs` is the Infor M3 call from which the Claude for Manufacturing plugin reads usage and open demand; on Oracle NetSuite the plugin uses usage history for the same input. A second call, `ARS200MI_ServerTimeZone`, provides the M3 server clock through its field `UTCTime`. The NetSuite counterpart of that clock reading is the account time zone.